A corporate trainer wants help revising an onboarding deck that he built months ago. He reasons that a tool can't revise slides well unless it can read them first, so he checks which tools fetch existing material.

Beautiful.ai MCP, the Claude marketplace connector that builds and edits Beautiful.ai presentations in the chat, has seven retrieval tools, each named with the prefix `get_`:

- `get_context`
- `get_presentation`
- `get_presentation_links`
- `get_presentation_theme`
- `get_slide`
- `get_slide_examples`
- `get_team_slide_template`

Three are named for a presentation: the deck itself, its links and its theme. Two are named for slides, one for a team slide template, and one for context. The marketplace listing says that the connector can keep working on any deck a user already has, which includes the trainer's onboarding deck.